**Annotated shell session: readying a fresh AWS account for Claude Platform on AWS**

Marek has just subscribed an AWS account to Claude Platform on AWS, the Anthropic-operated Claude API reached through AWS authentication and billing. His job will run on an EC2 instance and sign requests with AWS Signature Version 4 (SigV4). IAM permissions aside, a first call needs four things: an active AWS account with the subscription, the AWS CLI installed and configured, outbound web identity federation enabled, and the workspace ID. He already has the subscription, the CLI and the ID.

```bash
aws sts get-caller-identity
```

*Note 1.* This command confirms that the AWS credentials on the machine work. Credentials must come from a method that the SDK supports. The AWS default credential provider chain covers the EC2 instance metadata service (IMDS), which matches Marek's setup. It also covers ECS container credentials and web identity through `AWS_WEB_IDENTITY_TOKEN_FILE` and `AWS_ROLE_ARN`, used for IRSA and GitHub Actions.

```bash
aws iam enable-outbound-web-identity-federation
```

*Note 2.* One run is enough for each AWS account. The platform's gateway calls `sts:GetWebIdentityToken` server-side to mint a JWT, a signed token that it forwards to Anthropic, and that STS capability is off by default on every AWS account. Skipping this command is the most common setup error: each request then comes back with `"Outbound web identity federation is disabled for your account"`.

The CLI replies:

```text
[ERROR] (FeatureEnabled) ... already enabled
```

*Note 3.* Despite the word ERROR, nothing needs fixing. The setting is already on for this account, so Marek moves on.

```bash
aws iam get-outbound-web-identity-federation-info
```

*Note 4.* The last command verifies the setting and returns the account's issuer URL.